**Q: In Zoom Windows Meeting SDK Custom UI mode, am I right that a share source ID of 0 means sharing has stopped? And what do I call when a new ID comes in?**

Yes, 0 means sharing stopped. The callback in question is `onSharingSourceNotification(unsigned int nShareSourceID)` on the `ICustomizedShareRenderEvent` interface, which fires when the share source changes or sharing is closed.

The Windows Meeting SDK guide in the partner-built Zoom plugin for Claude (anthropics/knowledge-work-plugins) describes two cases. When the callback fires with a new ID, the app should call `SetShareSourceID(nShareSourceID)` and `Show()`. When sharing stops, `nShareSourceID` will be 0, and the app should call `Hide()`. Your handler therefore needs to check for 0 and choose between those two paths. This guidance is based on SDK v6.7.2.26830.